**Q: Authorization server field, Claude Desktop managed MCP server: what format?**

It takes a JSON array that holds the authorization server's `issuer` value, written exactly as that server's metadata states it. Two examples:

```json
["https://accounts.google.com"]
```

```json
["https://api.box.com"]
```

The Google value has no trailing slash, so don't add one. Copy the `issuer` from the metadata character for character rather than typing a URL from memory, and keep the brackets and quotation marks even for a single issuer. The field appears in the Enterprise Admin Console once the managed MCP server's **OAuth** menu is set to **Bring your own client**.